# How to Handle Zoom Smart Embed Events Defensively

The Smart Embed Event Contract, a reference file in the phone skill of the partner-built Zoom plugin for Claude, gives several rules for code that receives events from Zoom Smart Embed. The steps below arrange those rules into a handler design.

**1. Check the origin.** For security, the contract says to validate that an event comes from the expected origin, and it writes the condition this way:

```
event.origin === https://applications.zoom.us
```

In JavaScript the address has to be a quoted string:

```js
if (event.origin === "https://applications.zoom.us") {
  // handle the event
}
```

**2. Use `event.id` to catch repeats.** Deduplication means discarding a second copy of something already received, and idempotency means that processing the same input twice has the same effect as processing it once. The contract notes that `event.id` can be used for both purposes. A handler can remember the IDs that it has processed and skip any that turn up again.

**3. Parse permissively.** Events may carry extra flags, and the contract's example is the `enableAutoLog` behavior fields. Its advice is to keep a permissive parser for new optional fields, which means that a field the code has not seen before should not cause the event to be rejected.

**4. Log unknown event types.** When an event arrives with a type that the handler does not recognize, the contract says to route it into structured logs and not to treat it as a hard failure.

Step 1 is the strict check. Steps 3 and 4 call for tolerance, first toward unfamiliar fields and then toward unfamiliar event types.